**Troubleshooting privacy and encryption attributes on `anthropic_beta_workspace`**

These notes apply to the workspace attributes documented for the `anthropic_beta_workspace` data source in the Anthropic Terraform provider.

**Symptom: `inference_data_privacy` isn't being read.** This attribute reports where the Workspace's retained inference data and transcript copies go and whether Anthropic's human review applies. Terraform skips it unless `efs-2026-10-01` is in `betas`, so check that list:

```hcl
betas = ["efs-2026-10-01"]
```

**Symptom: `external_key_id` can't be set.** The field holds the ID of the customer-managed encryption key (CMEK) configuration used to encrypt data stored for the Workspace. CMEK must be enabled for the organization before the field can be set. The key configuration itself is created with the External Keys API.

**Symptom: attaching a key on Claude Platform on AWS returns an error.** That platform validates the key against the Workspace at the moment it is attached, and it reports a key-policy problem as an error on the same request. The KMS key policy is one place to look.

**Symptom: it's unclear whether the key configuration needs `compartment_id`.** This value identifies the Workspace's encryption compartment. For an AWS KMS key that isn't bound to a user profile, it belongs in the KMS key-policy condition, which scopes the key to the compartment. Keys on GCP and Azure don't need it in their configuration, since Anthropic automatically enforces the compartment binding on those clouds.